**Pairing effort with an output limit in coding agents**

Two Messages API settings must be chosen together for a coding agent. `output_config.effort` governs how many tokens Claude spends, and `max_tokens` caps the output. The recommended values depend on the model.

On Claude Opus 4.7, coding and agentic work begins at `xhigh`. That level is also the starting point for exploratory tasks, including repeated tool calling, detailed web search and knowledge-base search, and its token usage is meaningfully higher than at `high`. Whenever Claude Opus 4.7 runs at `xhigh` or `max`, the limit should be large enough for the model to think and act across subagents and tool calls. A first value of 64k tokens, tuned afterward, is a reasonable default.

Claude Sonnet 5.5 starts lower for the same kind of job. Agentic coding and multistep tool use begin at `medium` when the task is well specified and move to `high` when it is harder or longer. The levels `xhigh` and `max` belong only where evals show a quality gain. Outside agentic work, `high` is the starting point, except for chat and other latency-sensitive work, which begins at `medium` or `low`.

The output limit on Claude Sonnet 5.5 has to hold both thinking and the reply, since thinking counts toward it even when its content isn't returned. For agentic coding, the recommendation is 128,000, the model's maximum, with a streamed response. Java and PHP name the field `maxTokens`, while C# and Go name it `MaxTokens`.

| Model | Starting effort for agentic coding | Starting `max_tokens` |
|---|---|---|
| Claude Opus 4.7 | `xhigh` | 64k, then tune |
| Claude Sonnet 5.5 | `medium` or `high` | 128,000, streamed |